# Anatomy of a deployment file: the daily-brief quickstart

The daily-brief quickstart in the anthropics/claude-quickstarts repository is an agent that reads Slack channels and GitHub pull requests and posts one short brief to a Slack channel on weekday mornings. It runs on Claude Managed Agents as a scheduled deployment. The file that defines that deployment is `agents/daily-brief/deployment.md`.

A deployment answers five questions: which agent runs, where it runs, when it runs, which memory it has, and what spending cap applies. The file has two parts. YAML frontmatter, the block between the two `---` lines at the top, carries the settings. The text below it is the body, and the body becomes the first message of every run.

The frontmatter opens with these keys:

```yaml
name: Daily brief
agent: ./agent.md
environment_id: ./environment.yaml
```

The deployment is called "Daily brief". The agent and its environment are each defined in a separate file, and the deployment points to both by relative path. Although the key is named `environment_id`, the value in this quickstart is the path `./environment.yaml`.

The body is three lines long:

```
Write today's brief.
The reader's time zone is America/New_York. Work out every date in that zone.
Follow your run steps in order. Today's edition is titled "Daily brief, <weekday> <month> <day>".
```

Each run therefore starts with the same request. The agent is told to produce the day's brief, to take its run steps in sequence, and to build the edition's title from a template with placeholders for the weekday, the month and the day.